**The Roam Research Connector for Claude: Scope and Behavior**

Roam Research is an outliner-based, networked note-taking tool. A connector for it, listed in the Claude marketplace on claude.com, lets Claude read, search and write directly in the Roam graphs that a user selects. The listing's own summary is "Let Claude read, search, and write in your Roam graphs".

The reading side covers five kinds of content: pages, blocks, daily notes, comments and backlinks. Claude can read and search all five through the connector. It can also run queries across a graph, both structured queries and Datalog queries.

Graph guidelines shape how this work is done. A graph's guidelines include the user's naming conventions, page structure and recorded preferences. According to the connector's listing, Claude loads the guidelines of a graph at the start of work in that graph. The stated purpose is that Claude's reads and writes match how the user actually uses Roam instead of imposing a generic format.

The user sets the boundaries of Claude's reach, graph by graph. Each user decides which graphs to connect and what access level each graph receives. Neither decision is permanent: a graph's access can be adjusted, or the graph can be disconnected, at any time. Someone with several graphs therefore chooses both which of them Claude uses and how much access each connected one has.